`anthropic-beta: webhooks-2026-10-07` is the beta header required on each request to the Claude API endpoint that regenerates an organization webhook endpoint's signing secret, `POST /v1/organizations/webhooks/{webhook_endpoint_id}/regenerate_signing_secret`. Leaving it off produces a `404`, the same result as if the API did not exist. The header alone is not sufficient, since requests also return `404` until Anthropic has turned organization webhook endpoints on for the organization.